**Continuing a message thread under a changed user profile ID**

Message thread continuation on the Claude API depends on a steady `passthrough` user profile ID, the `uprof_` value for a company that buys API access from you. After a switch between that ID and a different one, or between that ID and none, the request to continue the thread returns a `404` error. The SDK thread helper responds by replaying the conversation in a new thread. Sending the same ID on every request in the conversation avoids the switch.